Adding, editing or removing Claude Code hooks in user, project and local settings can be done from within VS Code as of Claude Code 2.1.269. Hooks can also be viewed there, though managed hooks, plugin hooks and session hooks remain read-only. The place for this is the extension's command menu, through its Hooks dialog.